A car-rental company's help-desk tool has a download button beside each plugin, but its database stores only plugin IDs. The developer put the word `latest` in the download URL, and the request was rejected.

Archive downloads in the Plugins API for Claude Enterprise need a real version ID, and there are three places to find one. Reading the plugin gives `served_version_id`, the version that members are served, and `latest_version_id`, the newest version. The third option is `GET /v1/organizations/plugins/{plugin_id}/versions/latest`, which resolves `latest` to a version object whose `id` is the value needed.

For help-desk agents reproducing what a colleague sees, `served_version_id` is the better choice, since a pinned plugin stores new uploads without serving them. The ID then goes into `GET /v1/organizations/plugins/{plugin_id}/versions/{version}/content`. An Enterprise Admin API key with `read:plugins` covers all of these reads.